**How long are the worksheets supposed to be?**

As long as the lesson phase allows. The `k12-lesson-plan-creation` skill, one of the agent skills included with Claude for Teachers, tells Claude to size the student work to the class period. A lesson is divided into phases, each with its own minutes, and the test for a worksheet is whether a typical student finishes it in the minutes its phase allows. If a practice phase runs ten minutes, the worksheet for that phase should hold about ten minutes of work for a typical student in the class.